One entry in an agent's `tools` list gives it web search, file reading, code writing and further abilities in the Claude Managed Agents beta. Unless you configure a permission policy, the one in effect for these tools is `{"type": "always_allow"}`, reported under `default_config`. The entry is the pre-built agent toolset, added in Python as `tools=[{"type": "agent_toolset_20260401"}]`.